**Customer.io plugin: SDKs and integrations**

The Customer.io plugin in the Claude marketplace covers setup tasks as well as work inside Customer.io Journeys and Design Studio. Its listing states that users can add the Customer.io SDKs to their apps. It also states that they can set up integrations with their data warehouse, their CRM and other tools. The plugin connects Claude to Customer.io with the official MCP connector.